An administrator with managed settings for Claude Code on Windows may want the same settings to reach Claude Code running inside WSL. Release 2.1.118, dated April 23, 2026, made that inheritance possible, with WSL picking up the Windows-side managed settings. The behavior was controlled by a policy key called `wslInheritsWindowsSettings`.